# Design note: how Claude Code selects git submodules in a marketplace clone

From v2.1.295 onward, Claude Code fetches only the git submodules that hold plugin files when it clones a plugin marketplace repository. Before that version it fetched all of them, including nested ones, and one large submodule could push the clone past its timeout. The selection depends on where each plugin sits.

## Plugins in a subdirectory

A plugin such as `./plugins/formatter` has a clear boundary, so each submodule is judged separately. A submodule is fetched when it is the plugin's directory or a directory above it, when it lies anywhere beneath the plugin's directory, or when a symbolic link committed to the repository targets something in it.

## A plugin at the marketplace root

With `"source": "./"`, the outcome is all or nothing. Every submodule is fetched once any of these points into any submodule:

* a root directory of plugin components, such as `skills/`, `hooks/`, or `bin/`
* a path in the marketplace entry, in `plugin.json`, or in a config file such as `.mcp.json` or `hooks/hooks.json`
* a committed symbolic link
* a submodule's path, such as `vendor/tool`, appearing as text in a config file or in a file under a component directory

If none applies, that plugin gets no submodule. This suits a repository that serves as both a project and a plugin, whose submodules often matter only to the project's build.

## Unclear cases

Where Claude Code can't determine which submodules hold plugin files, it fetches them all. A `SKILL.md` at the root is one such case, since it makes the entire repository a single skill's directory. An unreadable marketplace file, plugin config file, or `.gitmodules` is another.